**Q: Two odd bugs in my Zoom Video SDK app on Windows: in one build I can't see my own camera at all, and in another my face turns up among the remote participants. What am I doing wrong?**

Both bugs are covered by the video-sdk/windows skill in the partner-built Zoom plugin (`anthropics/knowledge-work-plugins`). If you can't see yourself, the skill says you subscribed to the wrong user, and you should use `session->getMyself()` for self video. If you appear in the remote list, you didn't exclude yourself, so check `if (user != myself)` before subscribing. Its `onUserJoin` example does this, using its own `SubscribeToUser` helper:

```cpp
IZoomVideoSDKUser* myself = sdk->getSessionInfo()->getMyself();

for (int i = 0; i < userList->GetCount(); i++) {
    IZoomVideoSDKUser* user = userList->GetItem(i);
    if (user != myself) {
        SubscribeToUser(user);
    }
}
```